Hassan's shipping company reaches Claude through Claude Platform on AWS. He copied a colleague's skill upload command that points at `api.anthropic.com`, and he needs to know what to change for his setup.

The Create Skill Version request on Claude Platform on AWS uses a regional host, the AWS API key as a bearer token, and an `anthropic-workspace-id` header:

```bash
curl https://aws-external-anthropic.$AWS_REGION.api.aws/v1/skills/$SKILL_ID/versions \
    -H 'Content-Type: multipart/form-data' \
    -H 'anthropic-version: 2026-10-21' \
    -H "Authorization: Bearer $ANTHROPIC_AWS_API_KEY" \
    -H "anthropic-workspace-id: $ANTHROPIC_AWS_WORKSPACE_ID" \
    -F 'files[]=@/path/to/file'
```

Hassan sets `AWS_REGION`, `SKILL_ID`, `ANTHROPIC_AWS_API_KEY` and `ANTHROPIC_AWS_WORKSPACE_ID` before running it. The path `/v1/skills/$SKILL_ID/versions` and the `files[]` form data match the request sent to `api.anthropic.com`. All of his files must be in one top-level directory that has SKILL.md at its root.